`GetVideoCanvas()` is a method of `IZoomVideoSDKUser` in the Zoom Video SDK for Windows. It returns an `IZoomVideoSDKCanvas*`, the object used when the SDK itself renders a user's video. The partner-built Zoom plugin in anthropics/knowledge-work-plugins tags this path "SDK RENDERING" and lists four canvas methods at Level 4 of the hierarchy.

```
subscribeWithView(hwnd, aspect, resolution)
unSubscribeWithView(hwnd)
setAspectMode(aspect)
setResolution(resolution)
```